# How to decline a cookbook proposal with the `review-issue` command

A cookbook proposal is a GitHub issue that suggests new content or a significant addition to Anthropic's claude-cookbooks repository. When one is not a fit, the repository's `review-issue` command (`.claude/commands/review-issue.md`) gives Claude tone rules and a template called the Proposal Decline Response. These steps follow that template.

1. **Thank the author.** The template begins, "Hi @username, thanks for the detailed proposal!"
2. **State the reason plainly.** The command's Response Tone Guidelines tell Claude to be direct but not dismissive when declining. The template does this in one sentence: "While the concept is interesting, we focus our cookbooks on demonstrating Claude's native API capabilities directly."
3. **Give the author something to work on.** The guidelines ask for actionable next steps when possible, and the template provides them as three questions to consider:
   - "What specific Claude API features are you showcasing?"
   - "How is this differentiated from existing documentation?"
   - "Can users run this self-contained without external dependencies?"
4. **Offer to look again, on a condition.** The closing lines read, "If you can reframe the proposal around these questions, we'd be happy to reconsider. Thanks for your engagement with the SDK!"
5. **Post after approval.** The command has Claude present the draft and ask the user whether to post it. Once the user approves, the comment goes up through the `gh` command-line tool, where `$ARGUMENTS` is the issue number:

```bash
gh issue comment $ARGUMENTS --repo anthropics/claude-cookbooks --body "YOUR_RESPONSE"
```

The template promises reconsideration of a reframed proposal, and it does not promise acceptance.